**Q: Our dashboard's count of unique Claude Desktop users dropped after the late-December update. Did people stop using tasks?**

The drop may come from how tasks are identified. For third-party (3P) deployments, Claude Desktop v20.3155.1 (2026-12-24) changed the OpenTelemetry data of tasks. Before that release, each task had its own `user.id`. Afterward, all tasks on a computer shared one `user.id`.

Suppose that ten tasks ran on one computer. Earlier versions reported ten different `user.id` values for them, and v20.3155.1 reported one. Counts of users can fall for this reason alone. When you compare figures from before and after devices updated, keep in mind that the older numbers counted one ID per task and the newer ones count one per computer.